Who bears the usage for a vulnerability scan depends on how it was started. If a GitHub Actions job scans a pull request with the Claude Security plugin for Claude Code, the usage goes to whichever account owns that job's model credential. If you instead type `claude-security` in your shell, or launch the scan within a Claude Code session on a model available to you there, the plugin's scan is counted toward your usage.